The Action button can be configured to open Claude for iOS on iOS 18 and above. The setup happens in the Settings app:

1. Open the Settings app.
2. Go into the "Action Button" settings.
3. Swipe until you see "Controls."
4. Click "Choose a Control..."
5. Scroll to "Open Claude."
6. Click back into Settings.

With this done, the Action button is assigned to the "Open Claude" control.